Current-turn thinking, meaning the thinking blocks that belong to the assistant turn now in progress, counts toward input tokens in Claude's token counting endpoint (`messages/count_tokens`). Only thinking from previous assistant turns has a model-dependent rule: it counts on models that keep all prior turns and is stripped on models that keep only the last turn. Thinking in the current assistant turn is included in the `input_tokens` total.